**How are the Bitmovin connector's tools organized?**

They are grouped by name prefix. Each tool listed for the Bitmovin connector for Claude begins with one of five prefixes: `encoding_`, `general_docs_`, `observability_`, `player_` or `streamlab_`. One example from each group, in that order, is `encoding_ask_bitmovin_encoding`, `general_docs_fetch_docs_page`, `observability_query`, `player_render_stream` and `streamlab_createStream`. The `observability_` group is the largest, with eleven listed tools. The `player_` group has six, `general_docs_` and `streamlab_` have three each, and `encoding_` has one.